**Can Claude work through a whole data room, or is it one file at a time?**

I was told AI tools need documents fed in singly. We have hundreds to review on this deal.

**Answer:** Claude for Financial Services is not restricted to one file; it can process multiple documents in a single request. For due diligence, it can work through hundreds of documents from a data room, the collection of files shared for a deal. From them it extracts key commercial terms, financial metrics and risk factors. It can also identify material issues, create data extraction templates and organize its findings for your review.

There is a ceiling: large files or numerous documents may exceed Claude's input limit, so don't assume that any data room fits regardless of size.